Shoppers on a used-car comparison site say they want to see why Claude ranked one hatchback above another. The site currently shows only brief lines about the step in progress, and the developer hopes to keep those while adding the reasoning below them in the same request.

Those brief lines are thinking titles, a Messages API beta enabled by `thinking.display` set to `"titles"` and the `thinking-display-titles-2026-12-01` header on a streamed request. Titles take the place of the summary in each thinking block, so one request gets titles or summaries, never both.

The choice depends on what shoppers should read. To show the reasoning, use a thinking summary and give up the titles on that request. To show only the notes Claude writes between tool calls, use progress updates. Titles remain the option for a status line during the reasoning.